**Extended thinking as a migration source**

Extended thinking is the thinking configuration that developers leave behind when they migrate an integration from an earlier Claude generation to Claude 4.6 or a later model. Its successor on those models is adaptive thinking. The migration therefore has two parts: switch the configuration from extended to adaptive thinking, and use effort to govern thinking depth. On Claude 4.7 and later models, the extended thinking parameter `budget_tokens` returns a 400 error.